To block traffic to a server however the client addresses it, a rule on a single host name is not enough. The self-hosted Agent Proxy in Claude Code hands over the host name or IPv4 address that the client sent, so a request using another name or the server's IPv4 address doesn't match that rule. The dependable approach is a list of permitted hosts, with every unlisted host blocked. That logic belongs in the proxy's request hook, the one optional executable named `request` that runs ahead of Anthropic's check.